**Tool results are the only path for page content**

Tool results returned by your executor are the sole way webpage content gets to the Claude API when you use the browser use tool (`browser_toolset_20260801`). Everything a page supplies counts as untrusted input. That covers the values you report in a `browser_state` block: tab titles, tab URLs, and the `url`, `path`, and `error` of each download. Construct page reads from rendered content, meaning the accessibility tree or visible text, and avoid raw DOM source, so that hidden text is not passed to Claude.